An account executive hears that someone from a prospective client has signed up for her company's user conference. She knows the firm's name but not the person's, and she would like to find the registration without asking a colleague to pull a report.

The RainFocus connector lets Claude look up event attendees in four ways: by name, email, company, or custom attribute. Since she has only the firm, company is the one to use. Had she been given an email address or the person's name, either would serve as well, and a custom attribute is the fourth option. The connector's marketplace listing says attendee lookups are live from the event, without CSV exports. They require a RainFocus account with Integration Suite access and a configured MCP Profile, RainFocus's connectivity layer for AI agents.